# Worked Example: What Cox's Go-to-Market Agent May and May Not Decide

Cox Communications and Accenture were piloting a self-directed go-to-market agent when Anthropic published its Cox case study on June 29, 2026. One advertising decision shows how freedom and control are divided in that design.

**The case.** A prospective customer is expected to spend $1,000 in total, and the question is whether to advertise on Amazon.

**Who sets the steps?** The agent does. The team gave it room to define its own process instead of scripting each move, and it adjusts itself against goals like qualified-opportunity conversion and velocity.

**What knowledge can it draw on?** Accenture built a "Skill Studio," where Cox's business users write down tacit knowledge, the judgment that used to live only in people's heads, as reusable skills. One skill covers how to interpret competitive data and formulate actions from it. Most skills are optional, so the agent can use them but is not required to.

**May it place an ad?** Yes. Accenture's Katherine Mohrig said "the agent can choose to place an ad if it believes that will further its goals, and it will generate content for that ad."

**May it spend $10,000 to win this customer?** No. Mohrig used these very numbers to illustrate what is ruled out. The team added guardrails around brand, action, profitability, and spend.

**What happens afterward?** Lessons carry forward through the agent's persistent memory. The agent can also modify skills over time as it optimizes its actions and learns from its results.

**Where are the people?** They validate, oversee, and audit the funnel, and they leave the running of it to the agent.